**Making git on a runner trust a TLS-inspecting proxy**

A TLS-inspecting proxy signs traffic with a private certificate authority (CA), and git on a Claude Code self-hosted runner has to trust that CA when sessions use Anthropic-managed git. Operators of these environments (public beta, Team and Enterprise plans) can pick either of two fixes. Adding the CA to the system certificate store on the runner host makes git trust it without any environment variable. Alternatively, collect the CAs in a PEM file and name it in `GIT_SSL_CAINFO`, as in `GIT_SSL_CAINFO=/etc/ssl/corp-ca.pem`, which the runner handles specially from v2.1.283.